Ingrid teaches chemistry and has borrowed a public benchmark to compare models for a study aid. Looking through the misses, she finds one where the model's answer seems right to her and the answer key seems wrong.

Anthropic's eval-audit-and-sweep skill, in the anthropics/cwc-workshops repository, includes a check that ground-truth labels, the expected answers used for scoring, are correct. The method is to sample ten or so tasks and independently re-derive the expected answers. According to the skill's audit guide, public benchmarks routinely ship with a non-trivial fraction of wrong or arguable labels, and community re-annotations of widely used reasoning and coding benchmarks have repeatedly found meaningful label error rates in the originals. The check matters because wrong labels put a ceiling on measurable accuracy that has nothing to do with the model.